Two kinds of text typed into Claude for M365 are not passed onward by Anthropic's server, which forwards usage events to Anthropic's event logging service. For a job role missing from the list, only the choice of Other is forwarded. For the second kind, the full text arrives at the server, and only its length goes further. That second kind is the comment a user can attach when rating a response, an option that comes with a Claude account sign-in.